**Just added prompt caching to our Claude API calls. Can the Console show me whether it's working?**

Yes. Go to the **Usage** page of the Claude Console and find the **Rate Limit - Input Tokens** chart. One of its metrics is the cache rate, meaning the percentage of your input tokens that were read from the cache. The chart also shows two other values: the hourly maximum of uncached input tokens per minute, and your current rate limit for input tokens per minute. All three apply to a given rate limit, such as the one for a particular model. Note that the peak figure counts uncached input tokens, so read it together with the cache rate when you compare it against the limit.